**Where Claude asks users to allow embedded origins**

The request to allow an MCP App's embedded origins appears in one of two places for a custom connector, which is a connector added to Claude by URL. It can be part of the approval request for the tool that opens the view, or it can be a review opened from a line beside the view. Use the review if no approval request lists the origins. Once allowed, each origin shows up in `app.getHostCapabilities()?.sandbox?.csp?.frameDomains`. A view that opened before then receives an empty list. Availability is limited to certain organizations and conversations.